Lena freelances on a laptop with a small drive, and she keeps a monthly reminder to clear old Claude Code leftovers by hand.

Claude Code already does that job. An automatic sweep deletes session data under `~/.claude`, including transcripts, file history, plans, debug logs and caches, once a file passes the age set by `cleanupPeriodDays`. Without any change the period is 30 days. Lena can lower it to a week by setting `cleanupPeriodDays` to `7`, and the smallest accepted value is 1. Entering `0` produces a validation error.

The deletion happens only when Claude Code can safely work out the retention period; otherwise it pauses the sweep. A session run with `claude -p` and `--bare` skips the sweep too. The same number also decides when orphaned worktrees are removed automatically, so shortening it affects those as well.